The Claude Code sandbox affects nested skills, which are skills stored in a subdirectory's `.claude/skills/` folder below where the session started. While the sandbox is on, those skills don't load when Claude works on files in their subdirectory, and this continues after you turn the sandbox off until you restart. To use them, either start Claude Code in the subdirectory or run `/cd` with its path.